**Where to look when a Zoom Video SDK build breaks on Linux**

A Linux project built on the Zoom Video SDK can fail in CMake, at link time, while resolving header includes, at runtime or in the compiler. All five kinds of failure are covered by one troubleshooting document, titled "Common Build Errors". It belongs to the Zoom plugin, a partner-built Claude plugin for planning, building and debugging Zoom integrations, which is published in the anthropics/knowledge-work-plugins repository on GitHub.